# Dolly and the Teacher Workload Problem in the UK

Dolly is a small education company focused on the United Kingdom. Its platform uses Anthropic's Claude, accessed through the AWS service Amazon Bedrock, to save teachers time in three ways: it grades assignments instantly, generates research-backed lesson content, and creates detailed student progress reports.

The company grew out of a problem in the teaching profession. Anthropic's case study of Dolly cited the National Foundation for Education Research, which found that workload pressures had pushed UK teacher supply to a critical state. The case study described educators who routinely carry stacks of papers home to grade and give up evenings and weekends to administrative tasks.

Dolly's founders knew this burden from their own careers. They were former teachers who left the classroom for software engineering roles because of the repetitive administrative load of the job. One of them, Owen Morgan, is Dolly's co-founder and chief technology officer (CTO).

Morgan identified a second problem beyond the amount of work. "We discovered that teachers lack the time and proper tools to maintain quality records of student performance," he said. "Most rely on basic applications that pull generic comments from pre-written libraries, providing no real context or personalization." The case study tied this gap to outcomes for students: without meaningful data, teachers miss opportunities to intervene and support learners who are struggling.

Dolly's functions correspond to these two problems. Instant grading and generated lesson content address the hours that teachers spend, while detailed progress reports address the quality of the records they keep.